Release notes, knowledge base articles, videos and transcripts are the Ableton materials beyond product manuals for which Claude can be given search tools. Those tools are named `search_release_notes`, `search_knowledge_base`, `search_videos` and `search_transcripts`. A fifth tool, `get_ableton_knowledge_info`, is listed with them. These five sit alongside four manual-search tools in Ableton Knowledge, the plugin made by Ableton and offered in the Claude marketplace.